**I do macro research and I'm curious: has Balyasny applied agents to central-bank work, and is an economist still involved?**

It has, and the economist stays involved. Charlie Flanagan, Chief AI Officer of Balyasny Asset Management, said the firm's Chief Economist configured an agent workflow for a recurring central-bank analysis. The workflow reduced that analysis from roughly two days to approximately 30 minutes. Flanagan specified that the economist retains review and judgment. He gave this example in an interview Anthropic published on September 17, 2026, in answer to a question about what Claude Fable 5 had made possible for the firm.